**Q: Got a role-update event where one of the roles is null. Bad data?**

A: No, the null carries meaning. On a `claude_user_role_updated` activity in the Claude Compliance API feed (`GET /v1/compliance/activities`), `previous_role` and `current_role` are optional, nullable strings. A null `current_role` means the user was removed from the organization. A null `previous_role` means the user was added to the organization. So a join has no earlier role, and a removal has no role afterward. This Python snippet checks for an explicit null in each field:

```python
if "current_role" in activity and activity["current_role"] is None:
    print("removed:", activity["user_email"])
elif "previous_role" in activity and activity["previous_role"] is None:
    print("added:", activity["user_email"])
```